Support for turning off thinking, the Messages API option that has Claude answer without reasoning first, covers ten model IDs. The Opus models are `claude-opus-5`, `claude-opus-4-8`, `claude-opus-4-7`, `claude-opus-4-6` and `claude-opus-4-5-20251101`. The Sonnet models are `claude-sonnet-5-5`, `claude-sonnet-5` and `claude-sonnet-4-6`. The Haiku models are `claude-haiku-5-5` and `claude-haiku-4-5-20251001`. Each request must use the `thinking.type` value that its particular model accepts.